A travel guide publisher has home-made code that glues the tail of a cut-off chapter to the start of a follow-up response, trimming overlapping words. The developer wonders how much of that stitching is still needed after moving to a built-in way to continue.

With Resumable Messages, the Claude API beta enabled by the `resumption-2026-10-08` header, the application never joins two parts of a block. A paused response returns a resumption token and leaves the unfinished block out of `content`. When a resuming request completes that block, it arrives in `content` whole, with all of its output from every request. A chapter's `text` block that started in the first request and ended in the third appears in the third response with its full text. Prepending the fragment from `incomplete_content`, the information-only field for unfinished output, would duplicate text that the finished block already holds.